**How to spread an MCP Inspector load test over several processes**

A single Node process can only generate so much traffic, so at high load the MCP Inspector, rather than the server, may be what limits a run. The Inspector CLI's `--load-workers <n>` flag spreads one run over `n` generator processes.

1. Confirm that the server uses HTTP or SSE. Each worker opens its own session, so those are the only supported transports.
2. Choose `n` no larger than `--load-concurrency` or `--load-requests`.
3. Remove incompatible options: stepped load, `--load-interval`, `--load-connections`, `--load-churn`, `--load-subscribe` and `--output`.
4. Give the settings for the whole run, not for one worker:

```bash
mcp-inspector --cli https://example.com/mcp --method tools/call --tool-name search \
  --tool-arg query=mcp --load --load-concurrency 400 --load-rate 4000 \
  --load-duration 60 --load-workers 4
```

The CLI connects once first, so any sign-in finishes before a worker starts. It then re-runs its own command as four child processes that connect with stored credentials only. Concurrency, request count and rate are divided evenly, which here gives each worker 100 calls in flight at 1000 calls per second. The duration, warm-up, scenario and argument rows are not divided: every worker gets them as given.

Each worker's rate grid is offset so that the processes interleave into one even spacing, and the `{{seq}}` and `{{worker}}` argument placeholders stay unique across processes. Progress lines show the slowest worker's p50 and p99. The final summary merges the counts, error tallies and latency histograms exactly, adds `"workers": n`, and is what thresholds and baselines judge.

The flag exists only in the CLI. mcpdo, the Inspector client that runs load tests inside its daemon on the connection it holds, has no `--load-workers`.